Four blank rows remain in a project ticket at a commercial laundry service: release stage, beta header, data retention option and how to get access. The ticket covers letting Claude call route-planning tools that run as Model Context Protocol (MCP) servers on the company's private network.

The matching feature is MCP tunnels on Claude Platform, and the rows fill in like this:

| Item | Value |
| --- | --- |
| Release stage | Research preview, on the Claude API |
| Beta header | `mcp-client-2026-11-21` |
| Zero data retention (ZDR) | Not eligible |
| Access | Request form at https://claude.com/form/mcp-tunnels |

The developer submits the form first, then plans for requests to carry the `mcp-client-2026-11-21` header. Because the preview comes "as-is", the ticket also records that Anthropic makes no uptime, support or continuity commitment for it.